`service_tier` in the `usage` object of a Claude Messages API response states which service tier was assigned to the request. It appears alongside `input_tokens`, `cache_creation_input_tokens`, `cache_read_input_tokens` and `output_tokens`. In this response, the value `"priority"` shows that the request ran in Priority Tier, the legacy tier for organizations with an existing capacity commitment:

```json
{
  "usage": {
    "input_tokens": 410,
    "cache_creation_input_tokens": 0,
    "cache_read_input_tokens": 0,
    "output_tokens": 585,
    "service_tier": "priority"
  }
}
```